**Q: I've used Teamtailor for years and want to know exactly what Claude can call for candidate work once the plugin is connected. Which tools cover candidates and their applications?**

The Teamtailor plugin in the Claude marketplace lists several tools, meaning named operations that Claude can call, for this area. For candidate records there are `create_candidate`, `get_candidate` and `list_candidates`. Putting a candidate on a job is covered by `add_candidate_to_job`. Comments have two tools, `add_candidate_comment` and `list_comments`, and tagging has `add_tag`. Applications have their own pair, `get_application` and `list_applications`. The set therefore includes tools that retrieve candidate data and tools that create records or add to them.